**Ended scripts take their commands with them**

A script that the agent ends, in a Claude Managed Agents cloud environment with async tools (beta), loses more than its own execution. The server also ends the script's running command and the background processes that the command started. The command can't clean up, so it can leave locks or partly written files. The same occurs when the server ends a script at the memory limit for a thread's open scripts.